A Java developer runs Claude Code in a terminal beside his JetBrains editor. Since IT changed his laptop's settings, diffs no longer open in the editor and Claude no longer gets the code he has selected.

This follows from Claude Code's HIPAA settings example in the anthropics/claude-code repository. Its `deniedMcpServers` key names the built-in browser, computer use and IDE servers. They appear on the deny list because the MCP allowlist, `allowedMcpServers`, never evaluates them.

Denying `ide` stops Claude Code (local mode) terminal sessions from connecting to VS Code or a JetBrains IDE. As a result, `/ide`, IDE diff views, selection context and diagnostics stop working. The README counts this among the losses that administrators should tell developers about before they deploy the file.